A thinking block is the part of a Claude Messages API response, of type `"thinking"`, that holds Claude's reasoning. In a `claude-opus-5-6` response that uses adaptive thinking and makes a tool call, this block comes first whenever it exists. It does not always exist: Claude can skip thinking when the next step is obvious, so a response may reach its tool call with no thinking block ahead of it.